A Claude Code plugin that requires bi-directional streaming, builds collaborative features, depends critically on low latency or needs real-time updates should use a WebSocket Model Context Protocol (MCP) server, per the plugin-dev toolkit. A plugin that integrates with a REST API, authenticates with tokens, needs stateless interactions or follows a simple request/response pattern is pointed to the HTTP server type instead.